`http.request.resend_count` is an attribute that appears on an `anthropic` SDK OpenTelemetry span when the SDK retried the Claude API request. Retries do not create extra SDK request spans: one span covers the whole call, from the first attempt through any retries. In Python, a single `client.messages.create()` call therefore maps to a single `anthropic.messages.create` span. The SDK's tracing is in beta, and span names and attributes can change between versions.